**New here. My chatbot's history keeps growing, so how do I know it still fits before I send it to Claude?**

Measure it first with the token counting endpoint, `/v1/messages/count_tokens`. It takes the same structured inputs you use to create a message, including a system prompt, client tools, and base64 images or PDFs, and returns the total `input_tokens`.

That number helps in two ways. Compare it with the model's context window to confirm that the prompt fits, and shorten the history if it doesn't. Check it before sending to stay within the rate limits of your usage tier as well. Pass the `model` you intend to call, and leave some margin, because the count is an estimate that might be off by a small amount.